**Q: Users are getting blocked even though I picked "Allow the request" in our Inference hooks settings. Bug?**

No, that's the intended behavior. In Claude Enterprise Inference hooks, where your AI security server returns an allow or deny verdict on checked items, **Allow the request** counts as an enforcing mode. While **Enforce verdicts** is on, a deny from your server blocks the request under it, exactly as under **Block the request**.

The option governs the case where no verdict arrives. When the server is unreachable or verdicts time out, **Allow the request** fails open, and the request goes to the model without inspection. To receive verdicts without a deny blocking anything, set **Mode** to **Shadow mode**.